The Claude API is the platform for which Anthropic documents how token counting treats thinking blocks that fail the prefix check, the test that nothing before a block changed after Claude produced it. Four behaviors are stated for it. Counting can return the 400 error about a block "bound to a different conversation". It accepts `prefix_mismatch_behavior` under the beta header `anthropic-beta: thinking-binding-controls-2026-08-01`. It omits dropped blocks from the total. It returns no `input_transformations`, the array that lists dropped blocks in Messages responses. Preserved thinking runs on other platforms as well, but this description is scoped to the Claude API.